Machinists at a metal-fabrication shop ask an assistant about materials, tolerances and job queues. The vendor's hosted service offers hundreds of actions, and the developer doesn't want all their descriptions handed to Claude up front for a question that needs one of them.

The fitting pair is the tool search tool, which searches across large tool sets, and the `defer_loading` option of the MCP connector (beta, Messages API), which connects remote Model Context Protocol (MCP) servers. When `defer_loading` is `true`, the tool's description is not sent to the model initially. The default is `false`. Setting it in the `default_config` of the `mcp_toolset` covers the whole server:

```json
{
  "type": "mcp_toolset",
  "mcp_server_name": "shop-floor",
  "default_config": {"defer_loading": true}
}
```

To defer selected tools only, place the same option under their names in `configs`. The option is meant for use together with the tool search tool.